Two tools seem to contradict each other on a site reliability engineer's laptop. One says his resources exist, and the other says it can't find them. In a self-hosted sandbox demo from anthropics/claude-quickstarts, `ant apply` reports `Everything is up to date`, while `start.sh` says `no environment ID`.

Both are reporting accurately. `ant apply` creates the demo's agent and environment and records their IDs in a lockfile, `claude-lock.json`. He first ran it from another directory, the repo root, so the lockfile lives there. Later `ant apply` runs walk up the directory tree, adopt that file, and find nothing to change. The demo's scripts don't walk up: they only read the lockfile beside them, and there isn't one.

The runbook's remedy is to move that `claude-lock.json` into the demo directory, provided its keys read `./agents/...`. If they carry a longer path, he archives and reapplies instead.